**Run after run is failing with `session_creation_rejected_error`, yet the deployment keeps firing. I thought failures paused the schedule?**

Some do, but this error leaves a scheduled deployment in Claude Managed Agents (beta) unpaused in two situations.

The first involves async tools. If the deployment runs its sessions with async tools enabled and a run's session can't use them, that run fails and the deployment doesn't pause. When runs keep failing like this, update the deployment to turn async tools off by setting `async_tools` to `{"type": "disabled"}`. Sending `null` instead gets a 400 error.

The second is a retired model on Claude Platform on AWS. The deployment stays active and each scheduled trigger records the error until you update the agent and move the deployment to the agent's latest version.